Samuel maintains a code-review bot and has just flagged a large chunk of his repository's text for reuse across requests. The first run looked no faster, so he has no visible sign that anything was saved, or how much.

With prompt caching in the Claude API, the answer is in the response's usage stats. The `cache_creation_input_tokens` field reports how many tokens were written to the cache by a call that includes `"cache_control": {"type": "ephemeral"}`. Timing can't tell him, because the cache-creating call still processes every token. In the Python SDK, where `response` comes from `client.messages.create(...)`:

```python
print(response.usage.cache_creation_input_tokens)

# With a fallback value
print(getattr(response.usage, "cache_creation_input_tokens", 0))
```

For scale, the Claude Cookbook tutorial (August 14, 2024, `claude-sonnet-4-5`) reported 187,347 in this field after caching Pride and Prejudice.